Claude Sonnet 5.6's prefix check reaches beyond the model's own output: it also covers thinking blocks that Claude Sonnet 5.5 and Claude Haiku 5.5 wrote. The check requires that the system prompt, tools and messages ahead of a returned thinking block are unchanged. Migration work that touches the system prompt or tools should therefore land in new Messages API conversations. For a running conversation that needs an edit or already contains one, there are two choices: finish it on the current model, or drop the failing blocks.